**`--worktree` with `--tmux` and plugin hooks**

Launching Claude Code with `--worktree` and `--tmux` together changes which WorktreeCreate hooks take effect. With both flags, Claude Code creates the worktree before it loads plugins, so a WorktreeCreate hook supplied by a plugin doesn't run for that worktree. Defining the hook in a settings file instead makes it run with both flags. Versions before v2.1.300 had a broader gap: a plugin's WorktreeCreate hook didn't run with `--worktree` alone either.